During a handover at a travel-booking company, the incoming developer learns that her predecessor kept the credentials for three Claude Enterprise integrations in a notes file on his laptop. His account is already gone, but those Admin API keys belong to the organization and remain active. A key's secret works for anyone holding a copy.

Offboarding someone who created Admin API keys therefore includes replacing them, in this order:

1. Create replacement keys.
2. Switch each integration to its new key.
3. Delete the old keys.

Deletion is available in two places. One is the **Keys** section of the API settings page in claude.ai, found as **API** under **Organization settings** (https://claude.ai/admin-settings/api-access). The other is the API keys page of admin.claude.com (https://admin.claude.com/api-keys). Waiting is not a substitute, because a key created in claude.ai does not expire.